The hours ladder in quote-build, the quoting skill of the Claude for Manufacturing plugin, gives each machining operation a range as well as a single estimate. There is a low, an expected and a high figure for setup (a cost per job, in hours) and again for run (a cost per piece, in minutes). Every one of those bounds names what produced it. The range is printed on the internal cost sheet only; the customer quote carries prices, and none of the hours detail reaches the customer.